The finding, in the NCR contract of Anthropic's claude-for-manufacturing plugin, is the part of a nonconformance report (NCR) that records what was observed. Its required fields are `condition_found` (a string holding the observed condition), `is_subjective` (a boolean), `qty_found` and `uom`. A `measurements` list, marked "Degrades," holds objects, and each object carries characteristic, measured, nominal, tolerance, uom, gage and source_ref.